`client.beta.vaults.create(...)`, the SDK method that makes a vault in Claude Managed Agents (beta), can be called once per tenant or user, or just once for a single shared vault. A vault holds credentials that Anthropic manages on your behalf, and a session references it through `vault_ids` when it is created. Which arrangement to use depends on your application's model.